Which role should a summary take when it goes back into a Claude conversation, and where does it go? It becomes an `assistant` message at the head of the list, followed by the turns that were left out of summarizing. The replacement happens only if the response stopped with `"compaction"`. In the Claude Python SDK, with `summary` as the compaction response and `recent` as the retained messages:

```python
if summary.stop_reason == "compaction":
    history = [{"role": "assistant", "content": summary.content}, *recent]
```

This guarded assignment is the swap step of keep-tail compaction, a beta pattern using `compact-2026-09-04`.